**Q: My Snowflake SQL API v2 results show dates like `"18262"`. Setting `DATE_OUTPUT_FORMAT` should turn those into readable dates, right?**

It won't. The snowflake-api skill's reference in Anthropic's claude-tag-plugins repository states that the session parameters `DATE_OUTPUT_FORMAT`, `TIME_OUTPUT_FORMAT` and `TIMESTAMP_*_OUTPUT_FORMAT` only affect cast-to-string. All of them default to the account setting. They do not change the raw encoding of values in `data[]`, the array of result rows in the response. A `date` column therefore still arrives as integer days since epoch in a string, such as `"18262"`, whatever format you set. The format parameters matter only when the value is cast to a string.